**Letting Claude Cowork work with your own systems**

Claude Cowork can do more when it has direct access to your systems, and you control its permissions and access. A recruiter getting ready to prepare interview debriefs, for example, can link their tools as part of setup. The feature that provides these links is called connectors, and the place to configure it in Cowork is Customize → Connectors.